**What does the Create Listing for Etsy plugin for Claude actually do?**

Create Listing for Etsy is a plugin in the Claude marketplace that builds an Etsy listing from a photo and a few facts about the item. From that input it produces four pieces: a title, 13 tags, a description and a category. The result is saved as a draft, so the seller gets to check it. A seller with a photo of a new item and a handful of details could give those to Claude with the plugin added and then review the drafted title, tags, description and category afterward.